Neighborhood associations pay a small newsletter platform to draft their weekly bulletin, and the developer has been giving each new association its own recurring agent job. There are 870 associations now, and about forty more sign up each month.

Those jobs are scheduled deployments in Claude Managed Agents (beta header `managed-agents-2026-04-01`). A scheduled deployment runs an agent on a recurring cron schedule, and each firing creates a session on its own. The maximum is 1000 scheduled deployments per organization. The count applies to the organization as a whole, so the platform's deployments for other purposes draw from the same 1000.

At the current pace the platform reaches the ceiling in a few months. Going past 1000 requires contacting Anthropic support, so the developer should do that before association number 1001 arrives.